Most Claude models are never sent the tags that report remaining context window space. The Claude API injects those context awareness tags for Claude Haiku 4.5 and Claude Sonnet 4.5 alone, and developers do not write the tags themselves. When a team wants some other model to work within a stated budget, the feature to use is task budgets. Two caveats come with it: the feature is in beta, and the request must go to a model with task budget support.